**A grant-writing helper that pulls up too much**

A nonprofit's assistant searches past proposals to answer questions like "what outcomes did we report in 2022?" Since moving to Claude Opus 5.6, it opens far more material than such questions require.

On some tasks with search or document tools, Claude Opus 5.6 can read more than Claude Opus 5.5, and sometimes more than needed. Because this is non-coding work, the developer can add this text to the start of the system prompt:

```text
Keep each tool output small. Use narrow search terms and print only the few lines or the one section you need. Widen only if the first look misses. The reader sees only your final answer, not your research, so anything you found and left out is lost to them.
```

The text isn't recommended for coding. It slightly lowered web research and workflow scores in Anthropic's testing, so the developer should check answer quality.